**My custom image for a self-hosted Claude Managed Agents server launches `kubernetes/sandbox/worker.sh` from the release archive. Should I still prefix the command with the two `cma-with-*` wrappers?**

No. That script already starts the worker behind both wrappers, so you skip the prefixing step. The image still needs the two executable files in `/usr/local/bin`.

An image that starts the worker itself does need the prefix, so that the wrappers run before the worker:

```bash
cma-with-egress cma-with-repositories ant beta:worker run ...
```

Here `cma-with-egress` directs the session's tools to the egress gateway when the server has one, `cma-with-repositories` clones the session's repositories, and `...` stands for your own arguments to `ant beta:worker run`.